`AnalyticsProjectActivity` is the row type in the `data` array returned by Get Chat Project Usage in the Claude API (Claude Enterprise, `read:analytics` scope). Each row includes `project_id` (`claude_proj_...`), `project_name`, `message_count` (messages sent in the project on the requested day), `distinct_user_count` and `distinct_conversation_count`. In date-range mode, `distinct_user_count` is recomputed as an exact distinct count over the window, never a sum of per-day values. `distinct_conversation_count` is null on aggregated rows where a distinct count cannot be computed. An excerpt of a row:

```json
{
  "distinct_conversation_count": 0,
  "distinct_user_count": 0,
  "message_count": 0,
  "project_id": "project_id",
  "project_name": "project_name"
}
```